Per client, `open_telemetry` decides how the Anthropic Python SDK traces Claude API calls with OpenTelemetry. The option takes two kinds of value. `False` means that the client emits no spans. A dict configures tracing, and its keys include `tracer_provider` (the provider to use), `traces` (a nested dict that holds `content_mode`) and `conversation_id` (the conversation ID).

```python
from anthropic import Anthropic
from opentelemetry.sdk.trace import TracerProvider

provider = TracerProvider()

client = Anthropic(
    open_telemetry={"tracer_provider": provider, "traces": {"content_mode": "content"}}
)
quiet_client = Anthropic(open_telemetry=False)
```